Members of a running club ask their chat bot to add up weekly kilometres. Its maintainer writes TypeScript and is unsure where each `await` belongs once Claude's answer should arrive gradually across several tool-calling steps.

With the Claude TypeScript SDK's tool runner (beta), which executes tools and repeats requests automatically, the streaming layout uses two `for await` loops and two further awaits:

```typescript
const client = new Anthropic();
// calculateSumTool is defined with the SDK's tool helpers
const runner = client.beta.messages.toolRunner({
  model: "claude-opus-5-6",
  max_tokens: 1024,
  messages: [{ role: "user", content: "What is 15 + 27?" }],
  tools: [calculateSumTool],
  stream: true
});

for await (const messageStream of runner) {
  for await (const event of messageStream) {
    console.log("event:", event);
  }
  console.log("message:", await messageStream.finalMessage());
}

console.log(await runner);
```

The outer loop receives one `BetaMessageStream` per turn, and the inner loop reads its events. After the inner loop, `await messageStream.finalMessage()` supplies the turn's accumulated message. `await runner` comes last, after the outer loop ends.